**The proof tail in the math-proof siege skill**

The `/math-proof:siege` skill, part of the math-proof plugin for Claude Code, works on one hard mathematics problem in rounds of judge and worker sub-agents. After the rounds comes the proof tail, the stage that produces the final `proof.md` in the run directory, written DIR. The tail begins however the round loop ended: on a CONCLUDE verdict, on a TAIL verdict (the plan step failed three times), or on finishing round MAX_ROUNDS. It has five steps, lettered (e) draft, (f) refine, (g) select, (h) commit wave and (i) finalize.

Before any of them runs, the orchestrating session decides the tail's shape with the gate command of the skill's ledger script, which the skill abbreviates as SCRIPT:

```
SCRIPT gate DIR
```

Output that begins `CONCLUDE` means the claims ledger, the run's record of what is proved, refuted and open, holds the headline goal as settled and certified by two separate verify queries. The tail is then SHORT. Any other output, normally `REJECT: …`, makes it FULL. A line beginning `ERROR:` decides nothing: the command was malformed, since DIR has to come first as an absolute path, and it is corrected and run again. The session records "tail: short" or "tail: full" in state.md along with the gate's line.

A SHORT tail keeps the draft and finalize steps, drops refine and select, and reduces the commit wave to the single file DIR/r3_verify.md, which the session assembles itself by shell concatenation while writing no r3_q files. A FULL tail runs all five steps. Its refine step repeats REFINE_STEPS times, under the names refine_2, refine_3 and onward in order, each time as one `math-proof-judge` launch with the REFINE BRIEF.